A market-research dashboard has a Claude agent write charts and summaries for each client request. To find out what was produced, the developer scans the agent's final message for anything that looks like a filename.

Claude Managed Agents offers a proper listing of the files that belong to a session, meaning one run of the agent. With the Anthropic Go SDK, call `client.Beta.Files.ListAutoPaging`, set `ScopeID` to the session ID, and pass the Managed Agents beta in `Betas`:

```go
files := client.Beta.Files.ListAutoPaging(ctx, anthropic.BetaFileListParams{
    ScopeID: anthropic.String(session.ID),
    Betas:   []anthropic.AnthropicBeta{anthropic.AnthropicBetaManagedAgents2026_04_01},
})
for files.Next() {
    f := files.Current()
    fmt.Printf("%s %q\n", f.ID, f.Filename)
}
if err := files.Err(); err != nil {
    panic(err)
}
```

The result is an auto-paging iterator. `files.Next()` advances it, `files.Current()` returns the file, and `files.Err()` is checked once the loop has ended.